Setting up telemetry export for Claude Code is a job for managed or personal settings rather than the repository. An organization puts the configuration in its managed settings, or individuals add it to their `~/.claude/settings.json`. Committing it with a team's shared settings doesn't work: apart from some values that switch telemetry off, Claude Code disregards OpenTelemetry exporter variables found in a repository's settings files.